Kwame added three approved tool servers to the policy file on his team's workstations, but Claude Code still blocks them. He has started renaming files and reinstalling to find out which policy is winning.

Claude Code reports this directly. When an admin source sets `allowManagedMcpServersOnly` or an `allowedMcpServers` list and that value isn't the one in force, both `/status` and `claude doctor` name that source and key. Admin sources are remote settings, MDM or OS-level policies, and managed settings files.

On an affected machine, Kwame runs `/status` inside Claude Code, or this command:

```bash
claude doctor
```

If the output names his file and `allowedMcpServers`, his list is not the active one. While the MCP allowlist lock is on, the managed list comes from the highest-ranked admin source that sets one, so he should look for a list in an MDM policy or remote settings.